A study coordinator notices on Monday that a scheduled blood draw was missed the week before. She needs to know whose job it is to report the miss, how quickly, and to whom.

Example text in section 10.1.10 of the clinical trial protocol template in Anthropic's clinical-trial-protocol skill (anthropics/healthcare repository) makes the site investigator responsible for using continuous vigilance to identify and report protocol deviations. The template sets no fixed deadline. It says "within <specify number> working days of identification of the protocol deviation, or within <specify number> working days of the scheduled protocol-required activity," and each protocol fills in the numbers. All deviations must be addressed in study source documents, meaning the original trial records, and reported to the Program Official of the specified NIH Institute or Center and to the specified Data Coordinating Center or sponsor. She finds the actual numbers and names in her trial's finished protocol.